# Worked example: a two-tool weather server in the TypeScript Claude Agent SDK

This script defines two custom tools (functions Claude can call), puts both in one in-process MCP server, and asks Claude a question. The handlers return placeholder text.

```typescript
import { tool, createSdkMcpServer, query } from "@anthropic-ai/claude-agent-sdk";
import { z } from "zod";

const getTemperature = tool(
  "get_temperature",
  "Get the current temperature at a location",
  { latitude: z.number(), longitude: z.number() },
  async (args) => ({ content: [{ type: "text", text: `...` }] })
);

const getPrecipitationChance = tool(
  "get_precipitation_chance",
  "Get the hourly precipitation probability for a location",
  {
    latitude: z.number(),
    longitude: z.number(),
    hours: z.number().int().min(1).max(24).optional().describe("How many hours of forecast to return")
  },
  async (args) => {
    const hours = args.hours ?? 12;
    return { content: [{ type: "text", text: `Next ${hours} hours: ...` }] };
  }
);

const weatherServer = createSdkMcpServer({
  name: "weather",
  version: "1.0.0",
  tools: [getTemperature, getPrecipitationChance]
});

for await (const message of query({
  prompt: "What's the temperature in San Francisco?",
  options: {
    mcpServers: { weather: weatherServer },
    allowedTools: ["mcp__weather__get_temperature"]
  }
})) {
  if (message.type === "result" && message.subtype === "success") {
    console.log(message.result);
  }
}
```

**The optional field.** Because `hours` carries `.optional()`, Claude can call `get_precipitation_chance` without it. The handler then falls back to 12 through `args.hours ?? 12`.

**The server.** A server holds however many tools its `tools` array lists, and this one lists two.

**The query.** `query` comes from `@anthropic-ai/claude-agent-sdk` and is consumed with `for await`. The script logs `message.result` when the message type is `"result"` and the subtype is `"success"`. Here `allowedTools` pre-approves the temperature tool alone.

**Running it.** With tools, server and query saved in one file named `weather.ts`, run `npx tsx weather.ts`. A Python version in `weather.py` starts with `uv run weather.py` under uv, or with `python weather.py` under pip once the virtual environment containing the SDK is active.